`Unknown command` is what Claude Code reports in an interactive terminal session when you submit a `/` name that matches none of the session's commands. Nothing runs. The message repeats the name and offers the closest command name or alias that the command menu lists in that session:

```text
Unknown command: /hepl. Did you mean /help?
```

If no listed command or alias is close, there is no suggestion and the message stops after the name.